**Configuration file formats the Enterprise Admin Console reads**

The Enterprise Admin Console imports Claude Desktop configuration from JSON, `.reg` files, `.mobileconfig` profiles, and XML `.plist` files. On macOS, the file is the `.mobileconfig` or XML `.plist` that the MDM deploys; for a signed profile or a binary `.plist`, the console shows the command that converts it. On Linux, it is `/etc/claude-desktop/managed-settings.json`. With a bootstrap server, it is the JSON that the server returns. Hand-written JSON must put its keys at the top level, named exactly as in the configuration reference.